**Designing a table for workflow events in Ruby. Can the run ID column be `NOT NULL`?**

Almost, with one exception. In Claude Managed Agents (beta), every `workflow_run.*` event carries `workflow_run_id`, a `wrun_…` value identifying the workflow run (one execution of an agent-written program). The only time it's empty is on a `workflow_run.error` when no run was created. Ruby shows that as `nil`; it's `null` in JSON, `None` in Python and Rust, `Optional.empty()` in Java, and `""` in Go.

The same field links threads to runs: a thread is part of a run if its `session.thread_created` event had that run's ID. Other SDKs spell the field `workflowRunId` (Java), `workflowRunID` (PHP), and `WorkflowRunID` (C# and Go).